Take a Claude API prompt with 1-hour cache breakpoints at tokens 3,000, 5,000, 7,000 and 9,000, and a 5-minute breakpoint at 10,500. If only the first one hits, the bill shows 3,000 cache read tokens, 6,000 1-hour write tokens and 1,500 5-minute write tokens. If all five miss, there are no reads: 9,000 tokens are 1-hour writes and 1,500 are 5-minute writes. In mixed-TTL prompt cache billing terms, the last-hit position `A` is 3,000 in the first case and zero in the second.